**Autocomplete shows no `run_one()` on `EnvironmentWorker`. Is my SDK install broken, or was I misremembering the Claude Managed Agents self-hosted API?**

Your install is fine, because `EnvironmentWorker` has no `run_one()` method. Claiming and servicing a work item are handled like this:

- **Claiming** is done by `.run()`, the always-on loop that continues until cancelled, or by the mid-level poller.
- **Servicing one item that is already claimed** is done by `.handle_item()`, which does not poll. Depending on the SDK, the method is spelled `.handle_item()`, `.handleItem()` or `.HandleItem()`.

`.handle_item()` is therefore no substitute for "fetch the next job and exit", since it never takes anything from Anthropic's work queue. Something else must have claimed the item first, as happens for a container started by `ant beta:worker poll --on-work`.